After the destination is settled, the next question is what to do each day. A traveler headed to Kyoto for seven days might want sights such as temples, neighborhoods worth exploring, a restaurant for every meal, day trips, approximate costs and booking details. All of this can be requested as a follow-up in the Claude app conversation that produced the destination comparison, and Claude researches and assembles it as a day-by-day itinerary.